**Is there an Anthropic session where I can see what doctors have actually made with Claude Code, and is it live or recorded?**

Anthropic offers a webinar titled "Claude Code for Healthcare: How Physicians Build with AI," and it is available on demand. It shows tools for patient care that healthcare workers have built using Claude Code. The session also includes an open Q&A with Anthropic's Claude Code team, devoted to technical questions about applying Claude Code in healthcare environments. Daisy Hollman of the Claude Code team at Anthropic is one of the featured speakers, alongside two physicians, Graham Walker, MD, and Michał Nedoszytko, MD, PhD.